Finished an admin task such as adding a Claude API telemetry destination, and want your everyday credentials back? If you signed in to the `ant` CLI using `--profile`, that profile is now the active one. Until you switch, it serves every `ant` command and SDK client that specifies no profile, except where `ANTHROPIC_API_KEY` is set. Look at what the sign-in printed to find the name of your earlier profile, then pass that name to `ant profile activate`.